**Which Claude for Government apps are enabled out of the box?**

Of the three application switches in the **Product availability** category of the admin portal's **Config** page, only one starts on.

- **Claude Desktop** makes the Claude Desktop app available. Its default is on.
- **Claude Code** makes the Claude Code command-line tool available. Its default is off.
- **Claude for Microsoft 365** makes the add-in for Excel, Word, and PowerPoint available. Its default is off.

Members who want the command-line tool or the add-in therefore need a tenant administrator or organization owner to turn on the matching setting. An organization can't enable a product that its tenant has turned off.